# Design Review: Listing Documents in an MCP Application

**Proposal under review.** A team is building a chat app on a Model Context Protocol (MCP) server. They want an autocomplete menu of document names, and they want to attach a chosen document as context before the message goes to Claude. Their draft exposes the document list as a tool.

**Reviewer's comment 1: consider who needs the data.** Each MCP primitive serves a different part of the application ecosystem. Tools serve the model, resources serve the app, and prompts serve the users. The consumer of this document list is the app's interface, which points to a resource.

**Reviewer's comment 2: consider who decides on timing.** The menu has to be filled at a moment your code chooses. Resources are app-controlled: application code decides when to fetch the data and how to use it, typically for UI purposes or to add context to a conversation.

**Reviewer's comment 3: both features are common resource cases.** Resources are the primitive for getting data into an app. Populating autocomplete options, displaying lists of available documents or files, and adding context to messages before sending them to Claude are all common uses. The proposal involves all three.

**Reviewer's comment 4: a familiar comparison.** Claude's official chat interface has an "Add from Google Drive" option. After the user clicks it, the application fetches a list of that user's documents and shows them in the UI. That is app-controlled behavior in service of the interface, the same pattern the team needs.

**Recommendation.** Expose the documents as resources and have the application code fetch them.